Claude's Microsoft 365 connector can be restricted at three levels for work or school accounts. Disabling the connector in Claude organization settings is a complete shutdown of all its access. Revoking individual permissions in the Microsoft Entra Admin Center turns off specific capabilities, such as reading email or sending Teams messages. Finally, each person can disable capabilities during a chat by selectively toggling off the connector's tools.